**If my Claude Code hook prints valid JSON with `permissionDecision` set to `"allow"` but exits 2, which one counts?**

The exit code. When a hook exits 2 and its stdout is JSON that passes schema validation, Claude Code still reads the JSON output fields, but the action stays blocked. A `permissionDecision` of `"allow"` cannot let it through.

Two exceptions are worth knowing. On the `Elicitation` and `ElicitationResult` events, Claude Code ignores the `hookSpecificOutput` of a hook that exits 2. And JSON that sets `continue: false` is a separate case: on events such as `Stop` and `SubagentStop`, that field takes precedence over exit code 2, so the turn ends.